**Screenplay feedback that ends early and gets retried**

A script coverage service, first written for Claude Sonnet 3.7, sends whole screenplays and years of revision notes through the Messages API. After the move to Claude Sonnet 5.6, a few very long jobs end partway through, and the service files them as unknown failures.

The cause is the context window limit. When a response fills the context window, Claude Sonnet 5.6 gives `model_context_window_exceeded` as its stop reason, the value that says why a response ended. The service's handler has never seen that value, so it needs its own entry:

```python
KNOWN_STOP_REASONS = {"end_turn", "tool_use", "model_context_window_exceeded"}
```

This step belongs to the migration from Claude Sonnet 4, and those steps also cover earlier Sonnet models such as Claude Sonnet 3.7.